**Q: Our older code sends `role_arn` when creating Managed Agents sessions on Bedrock. While migrating to `execution_identity`, can I send both, or just set `role_arn` to ""?**

Neither works. In the beta Create Session endpoint for Claude Managed Agents on Amazon Bedrock (`POST /anthropic/v1/sessions`), `role_arn` is the optional IAM role in your account that the session runs as, up to 2048 characters. It is the older name for `execution_identity`, and every rule for that field applies to it too.

A request that carries both `role_arn` and `execution_identity` fails with a 400 error. An empty string does not count as leaving `role_arn` out, so `"role_arn": ""` also fails with a 400 error. Once you send `execution_identity`, remove the `role_arn` key from the request body entirely.